**Reading `✘ Failed to connect` next to an MCP server**

Seeing `✘ Failed to connect` beside a server name tells you that Claude Code was unable to reach that MCP (Model Context Protocol) server. The command that displayed it still ran properly. This label is one of several health statuses, alongside `✔ Connected` and `! Needs authentication`, and every listed server gets one. The command that produces this per-server view is `claude mcp list`.